**Why doesn't my plan review run when `/plan` opens a sidebar?**

*I review plans with a hook using a `*` matcher. Since `/plan` started opening a sidebar in Claude Code, the review never triggers. What happened?*

When `/plan` opens a sidebar, Claude carries out the plan without calling `ExitPlanMode`, the plan-approval tool, so there is no such call for your hook to catch. Claude Code has an exception: if a hook in a settings file or in a plugin's `hooks/hooks.json` names `ExitPlanMode` in its matcher at session start, `/plan` enters plan mode instead. A `*` matcher does not count as naming the tool. Turn off the sidebar if you review plans by some other route, such as a `*` matcher, a skill's hook, or a permission rule on `ExitPlanMode`.